**When a Claude Code skill fits**

A skill in Claude Code turns a recurring task into a reusable command, defined in a `SKILL.md` file. It is the right choice when you repeat the same multi-step prompt regularly and want the whole team to be able to use it. Typical candidates are pre-commit checks, standup summaries, PR descriptions and release notes. A skill named `ship`, for instance, gives you a `/ship` command.